**Q: I'm new to all this. I'm learning to build RAG with Claude on Vertex AI and everyone keeps saying "text embedding". What is that, in plain terms?**

A text embedding is a numerical representation of the meaning contained in some text. It converts words and sentences into a format that computers can work with mathematically. A sentence such as "I'm very happy today!" becomes a list of numbers, and so does "That movie wasn't great", or even "abcd". The term comes up in RAG (retrieval-augmented generation) because embeddings are the foundation of semantic search, the most common way to find which chunks of a document relate to a user's question. A specialized embedding model creates them, since Claude can't generate embeddings directly.